Explicit user consent, domain by domain, comes before any webpage content is accessed. That rule applies to Firefox Control, a Claude marketplace plugin that connects AI assistants to Mozilla Firefox as an MCP (Model Context Protocol) server. The mechanism for giving consent is browser-side permissions, and until the user has approved a given domain, the content of pages on it is not accessed.